An agent that handles items one after another, such as tickets in a support queue, has clear boundaries between units of work and benefits from keeping context accumulation minimal. Frequent compaction, where history is summarized and cleared, achieves that. For such sequential, iterative tasks, the Claude Cookbook of November 24, 2025 recommends a low threshold of 5k-20k tokens, while cautioning that an overly small value may cause the summary itself to trigger compaction. The value goes in `context_token_threshold` within `compaction_control`, which `tool_runner` reads in the Anthropic Python SDK (0.74.1+). The cookbook prefers server-side compaction for Opus 4.6.